Taking over a colleague's laptop setup, QA engineer Bea finds a few lines of JSON in Claude's settings and wants to understand what they make the app do before she changes anything:

```json
{
  "mcpServers": {
    "weather": {
      "command": "dotnet",
      "args": ["run", "--project", "/ABSOLUTE/PATH/TO/PROJECT", "--no-build"]
    }
  }
}
```

This is an entry for a Model Context Protocol (MCP) server in `claude_desktop_config.json`, and it tells Claude for Desktop two things. The key, here `"weather"`, is the server's name. The `command` and `args` together describe how to launch it. Joined up, this entry for the C# weather server from the MCP tutorial runs:

```bash
dotnet run --project /ABSOLUTE/PATH/TO/PROJECT --no-build
```

Bea can read any such entry the same way: the key names the server, `command` is the program, and `args` lists what follows it. The placeholder stands for the project's absolute path.